**I'm building an MCP client and would like refresh tokens. How do I ask for them, and can I count on getting one?**

Declare that you want them, but plan for not receiving one. The Model Context Protocol (MCP) authorization specification (2026-07-28, HTTP-based transports) gives the same guidance for OAuth and OpenID Connect. A client that wants refresh tokens SHOULD list `refresh_token` among the `grant_types` in its client metadata. Any refresh token that it receives MUST stay confidential both in transit and in storage, as OAuth 2.1 Section 4.3 specifies.

Issuing one is at the authorization server's discretion, so the client MUST NOT assume that a refresh token will come back. Write your token handling so that it still works when none is issued.